Marta, a recruiter, remembers that a hiring manager said something specific about salary range a few weeks ago. She cannot recall which call it was, and she needs the precise wording before she repeats it to a candidate.

With the Fireflies connector added to Claude, she has four ways to narrow the search across her Fireflies meetings: by keyword, by person, by date or by channel. She can ask Claude to look for the hiring manager's name, for the word "salary", or for calls from a certain week. Once Claude finds the passage, it can pull the exact quote together with the moment it was said. The connector supplies full transcripts with speakers and timestamps, so Marta gets the manager's own words and the point in the call where they appear.